A design that calls for "upload the PDF once, then pass its ID in each message" depends on where Claude is being accessed. If the answer is Google Vertex AI or Amazon Bedrock, the design won't work, because referencing an uploaded file by `file_id` isn't possible there. The capability behind that design is the Claude Files API, which those two platforms do not offer.